People installing an MCP connector from the Claude directory are shown an indication of quality for each listing. That indication does not change how the connector's tools run, because tool behavior is identical whichever one the listing has. The signal is the connector's label, which reads either Community or Verified. What the label does affect is MCP Apps: their embedded websites and entry points need a Verified listing when the connector is in the directory.